Before publishing his charting tool's instruction folder for Claude, Mateo looks through what his build step copied into it. Alongside the Markdown he finds `examples.zip`, a minified JavaScript bundle, and a stray `.DS_Store`.

The folder is a skill that his MCP server serves through the MCP Skills extension, and his server is headed for the connector directory. Anthropic scans skills from directory connectors, and from custom connectors in Enterprise organizations with security scanning turned on. A scanned skill must leave out three kinds of files: archives, compiled or minified code, and system files such as `.DS_Store`.

Mateo removes all three items from the folder and from the `resources` array of the skill's `skills/list` entry. He puts the examples back as individual unpacked files and lists each one. Removing or adding files creates a new skill version, which gets scanned when Claude tries to load it.